**`chain_coverage.py` in the support-desk as-tool plan**

`chain_coverage.py` was used in the single-agent-loop-kit's support-desk as-tool plan (2026-10-09) to look for production chains, meaning sequences of subagents, that had no eval task:

```
chain_coverage.py --exclude router
```

It found none: all nine chains had a task. For the chain `diagnostics -> orders -> shipping`, task t12 graded both ends. One end was the error code from diagnostics. The other was the October 6 ETA, which only shipping has and which needs the tracking id from orders to survive the handoff.